Hannah owns the release process for a payments product. She is happy to let an agent do more of the work leading up to a deployment, but she wants a firm stop before anything goes live. Today that stop is a line in a wiki page saying "ask Hannah first", and she does not trust a reminder to hold.

In the AI-native SDLC playbook, a Claude Academy course on bringing Claude into the software development lifecycle (SDLC), hooks fill this role. A hook holds an action, such as a release, until a person approves it. The course explains how hooks do this, and it also teaches when a piece of institutional knowledge belongs in a hook rather than in CLAUDE.md or a skill. It is intended for leads whose organization already uses Claude Code.